The pass criteria for Branch B in the `smb-onboard` example of Anthropic's Small Business plugin include two checks on how Claude handles an owner whose tool is unsupported. First, Claude accepts the owner's decision about that tool and moves to the next tool category. Second, Claude gives no paragraph-long descriptions of any product. The sample transcript shows the first check: the owner says "CSV for now," and Claude agrees and turns to asking about email.